**Q: Of everything that can go wrong in a generated business report, what does Anthropic's Small Business plugin treat as the worst?**

A: The gotchas file for the plugin's report-builder skill calls filling in a plausible number for a missing one "the most serious failure in the skill." Its reason is that a report is a document owners act on and forward, so an invented figure that looks reasonable can survive several hands before anyone catches it. The file's bad example is this line:

```
Labor — approximately 30% of revenue
```

In that scenario the payroll accounts returned nothing, so the percentage came from nowhere. The correct line marks labor as n/a and gives the reason.